A consultant who set up Claude for a dog-grooming business is asked which tools touch client records and bills. The owner wants a written list before the accounting connection is replaced.

The "[Retiring] Intuit QuickBooks" connector lists two customer tools, both beginning with `qbo_contact_`:

- `qbo_contact_create_customer`
- `qbo_contact_search_customer`

It lists five invoice tools, each beginning with `qbo_sales_`:

- `qbo_sales_create_invoice`
- `qbo_sales_update_invoice`
- `qbo_sales_delete_invoice`
- `qbo_sales_duplicate_invoice`
- `qbo_sales_get_invoices`

The customer names cover creating and searching, and the invoice names cover creating, updating, deleting, duplicating and getting. The consultant can add a note on timing: this connector will be removed from the directory on Dec 22, 2026, and will stop working in January 2027, with "Intuit QuickBooks" named as the connector for continuing in Claude.